A freelance writer who covers currency markets keeps a dozen browser tabs open every week, trying to find when government figures were scheduled, when they actually came out, and where each number originated. She would like to do that work inside Claude.

FXMacroData, a plugin listed in the Claude marketplace, is aimed at this kind of task. According to its listing, it offers "Official economic data, release calendars and actual release times, with source-linked charts, release replays and FX backtests." FX is short for foreign exchange. For the writer, the relevant parts are the calendars, the actual release times and the charts linked to their sources. To get it, she opens the FXMacroData page at claude.com/marketplace/plugins/fxmacrodata and selects "Add to Claude".